**Q: "Advisor" and "orchestrator" keep coming up in Claude cost discussions. Same idea, different names?**

They are different designs, distinguished by which model is in charge. In the advisor shape, a cheaper executor model runs the loop and consults a frontier model on hard decisions. In the orchestrator shape, a frontier model plans and delegates bulk work to cheaper worker models.

These are exactly the two shapes in which Anthropic measured two Claude models beating one, and each pays off only under particular conditions. Both are architecture changes and must be validated as such. If your design routes one conversation between models, it also inherits the model-switch costs: a cold prompt cache and, where the new model cannot read the old one's thinking blocks, lost reasoning.